**Which parameter handles auto-summarizing history in the Anthropic Python SDK?**

It is `compaction_control`. The Claude Cookbook's November 24, 2025 recipe on automatic context compaction uses this parameter for SDK-based compaction, meaning that the SDK compresses the conversation history into a summary when token usage exceeds a configurable threshold. The parameter is meant for agentic workflows with tool use, where a conversation can grow very large as the agent iterates on a complex task, and it manages that context automatically. The recipe requires Anthropic SDK version 0.74.1 or later and Python 3.11 or higher. For Opus 4.6, the same recipe recommends server-side compaction, which needs no SDK-level configuration.